The landing page for a music festival looks finished but static. Its creative director wants elements that move and respond to visitors, and he is particular enough that he expects to adjust the outcome himself afterward.

The Webflow plugin for Claude divides this work in the way he wants. Its Claude marketplace listing, under the heading "Bring it to life," says a user can add motion and interactivity to a page and then fine-tune the result personally on a visual timeline. The first step comes from a prompt: he describes the effect in plain language, and the agent makes the change in his actual Webflow site. The second step is his own hands-on work on the visual timeline, where he refines what the agent added.